**Q: With `GIT_SSL_CAINFO` set on a Claude Code self-hosted runner, does the initial clone verify against my PEM file directly?**

Not normally. When sessions use Anthropic-managed git, meaning Anthropic serves their clones, fetches and pushes, a runner on Claude Code v2.1.283 or later runs its own clone and fetches without the variable. It checks Anthropic-managed git against a per-session certificate file that it writes itself.

Your CAs still count, because the runner builds that file from the host's system CA bundle and the certificates in your file. If the runner can't build it, it logs a `[runner:warn]` line containing `did not build the certificate file`, and git uses your file as it is for Anthropic-managed git. Self-hosted environments are in public beta on Team and Enterprise plans.